**Q: If my TypeScript Agent SDK run errors out partway through editing, I figure my checkpoint info is lost and I can't rewind. True?**

A: Not when the failure is an error result. In the TypeScript Claude Agent SDK, a single-shot `query()` yields the error result and then throws, so the loop has already captured the checkpoint ID (the user message UUID used by file checkpointing) and the session ID. Declare both outside the loop and wrap the `for await` in try/catch:

```typescript
let checkpointId: string | undefined;
let sessionId: string | undefined;

const response = query({
  prompt: "Add doc comments to utils.ts",
  options: {
    enableFileCheckpointing: true,
    permissionMode: "acceptEdits" as const,
    extraArgs: { "replay-user-messages": null }
  }
});

try {
  for await (const message of response) {
    if (message.type === "user" && message.uuid && !checkpointId) {
      checkpointId = message.uuid;
    }
    if ("session_id" in message) {
      sessionId = message.session_id;
    }
  }
} catch (error) {
  console.error(`Session ended with an error: ${error}`);
}
```

Connection or process failures yield no result message. Check `if (checkpointId && sessionId)` before resuming the session and calling `rewindFiles()`.